**Editor's markup: corrections to a team wiki about Claude Platform**

The team wiki fell behind in summer 2026. Each old line appears with its correction.

**Old:** "Prototype prompts in Workbench."
**New:** Use playground at platform.claude.com/playground, the Claude Console tool that Workbench became on August 18, 2026. It supports every Messages API parameter, shows the full SDK request and the API response for each run, and includes templates for features such as code execution and web search.

**Old:** "Batch summaries use `claude-opus-4-1-20250805`."
**New:** Claude Opus 4.1 was retired on August 5, 2026, and all Claude API requests to it returned errors from then on. The recommended upgrade was Claude Opus 5. Researchers could request continued access through the External Researcher Access Program.

**Old:** "Dreams cannot use Claude Opus 5."
**New:** Dreams, a research preview, added support for Claude Opus 5 on August 1, 2026.

**Old:** "Skills in our GitHub repository are invisible to agents."
**New:** From August 7, 2026, a Claude Managed Agents session that mounts the repository discovers skills in its root `.claude/skills` directory automatically at session start, for use in that session.

**Old:** "A response does not say which workspace handled it."
**New:** The `anthropic-workspace-id` response header, added on August 11, 2026, carries the `wrkspc_`-prefixed ID that the API key or access token resolved to, even when that is the default workspace.

**Old:** "The Compliance API has no transcripts from users' machines."
**New:** A Claude Enterprise beta on August 11, 2026, covered local Cowork and Claude Code sessions. `GET /v1/compliance/apps/sessions/local` lists them, appending `/{session_id}` returns metadata, and appending `/{session_id}/messages` returns the transcript. Use the existing Compliance Access Key with the `read:compliance_user_data` scope.